**A coworker thinks Claude 2.0 still works as a cheap fallback if we call it rarely. Can we keep it in our failover list?**

No. Claude 2.0 was retired on July 21, 2025, together with Claude 2.1 and Claude Sonnet 3. From that date, all requests to those three models began returning an error, however seldom they were sent. A failover entry that names Claude 2.0 would only add a failing call to your chain, and swapping it for Claude 2.1 or Claude Sonnet 3 wouldn't help, since the same retirement covered them. Remove all three from the list.